**How to declare the bash and text editor tools in each SDK language**

The Claude API's bash tool (shell commands) and text editor tool (file viewing and editing) are defined by Anthropic, and your application executes them. The declaration differs by language.

**Python, TypeScript, Ruby and cURL.** For bash, put a plain object in the tool list:

```json
{"type": "bash_20250124", "name": "bash"}
```

**Go.** Wrap the typed parameter in the tool union:

```go
anthropic.ToolUnionParam{OfBashTool20250124: &anthropic.ToolBash20250124Param{}}
```

**Java.** Use the builder from `com.anthropic.models.messages`:

```java
.addTool(ToolBash20250124.builder().build())
```

**C#.** The class comes from `Anthropic.Models.Messages`:

```csharp
Tools = [new ToolBash20250124()]
```

**PHP.** Instantiate the namespaced class:

```php
tools: [new \Anthropic\Messages\ToolBash20250124()]
```

Each typed form carries the date suffix `20250124`, matching the `bash_20250124` type string in the JSON form.

**The text editor.** Its JSON declaration pairs a different type with a longer name:

```json
{"type": "text_editor_20250728", "name": "str_replace_based_edit_tool"}
```

Add the optional `max_characters` field when you want an upper limit on what the `view` command returns. Java developers have a typed `ToolTextEditor20250728` builder, also in `com.anthropic.models.messages`, and the remaining statically typed SDKs name their classes on the same pattern.

**A mistake to avoid in every language.** Do not build the bash tool through the custom-tool path by writing your own definition and calling it `"bash"`. The API treats such a definition as a user-defined tool, and the built-in behavior of the Anthropic-defined tool does not come with it.